Tidying old reminders out of the conversation history looks harmless but is not, on Claude Fable 5.2. Removing one, or changing its wording, alters an earlier turn and makes the later thinking blocks invalid, so past reminders are left in `messages` exactly as sent. A reminder is scoped to one turn at the time it is sent, as a turn-scoped system message carrying `clear_at: "next_user_message"`. The feature is in beta and requires the `mid-conversation-system-clear-at-2026-08-21` header.